A university admissions office feeds applicant essays to a Claude agent for summarizing. After a batch of 140 uploaded files was refused, the developer split them into two opening messages of 70 each, and the request still failed with a 400.

Splitting did not help because Claude Managed Agents counts across the whole list. A session create request returns 400 when `initial_events`, the events sent at creation, holds more than 100 file-sourced `document` content blocks in total, however they are divided among events. A separate limit concerns size: a request body over 32 MB returns 413.

The status code helps tell the two apart. A 413 means the body must shrink to 32 MB or less, while this 400 means the list must drop to 100 file-sourced documents or fewer. A rejected request creates no session, so the office could retry with two sessions of 70 essays each.